Elena is reworking an authentication module. On one small pull request she wants a single look from Claude. On a large one she wants a fresh look after each push for a few days, and then quiet once it settles.

Code Review for Claude Code (Team and Enterprise plans, not with zero data retention enabled) supports this through comments on the GitHub pull request:

```
@claude review
@claude review always
@claude review stop
```

Each line is a separate comment. The first starts a single review without opting the pull request into push-triggered reviews, and it works regardless of the repository's configured trigger. The second starts a review and opts that pull request into push-triggered reviews going forward. The third turns those push-triggered reviews off.